A carousel or grid design gives every product its own image slot, so each slot has to be accounted for before anything is generated. Claude lists them one at a time, ties each to a named product, and confirms its `asset_id`, the identifier a Canva image upload returns. A slot with no product is marked missing and raised with the owner, as in this line:

```
Slot Product3_Image → —                     → MISSING, ask the owner
```

This procedure is laid down in social-content-engine, a skill in Anthropic's small-business plugin.